**So Claude just made tl;dv's per-meeting summaries faster, and that was it?**

No, speed was only part of the change. Anthropic's case study on tl;dv, the meeting intelligence platform, says that with Claude its customers received customized reports instead of simple meeting summaries. Those reports identified trends across weeks' worth of meetings at once and gave concrete recommendations. The study credits Claude's analysis capabilities for these deeper, more actionable insights from meeting data, and it says this depth moved tl;dv from a basic transcription service to a business intelligence tool.